**Project visibility settings and removed members in Claude Team and Enterprise**

A project's visibility settings decide what happens to it after a user is removed from a Claude Team or Enterprise organization. Remaining members cannot access a project that was set to private. A project shared with the entire organization shows up under the "Team" tab, and one shared with specific users only shows up under "Shared with me" for those users. Because visibility is a setting of the project, one removed user's projects can end up with different outcomes.